Tenable Hexa AI, as its Claude Marketplace listing describes it, orchestrates an autonomous fleet of AI agents. The listing gives two aims for that fleet: delivering an always-on defense and driving operational ROI (return on investment). Its summary line for the product reads, "Automate complex security workflows and transform exposure intelligence into continuous action."